Accuracy of 50% to 70% is what manual data categorization often achieves even when there are incentives for quality, according to a Clay leader quoted in Anthropic's case study of that sales outreach company. He added that manual work is slow and error-prone, that AI suits such repetitive tasks better, and that AI-powered tooling had been "a multiplicative force" given Clay's size. These views belong to Yash Tekriwal, Clay's Head of Education.